An "incomplete" badge appears in a codebase-documentation generator only when Claude's output hits the token limit set in the request. Some clipped chapters still get published without the badge.

Two more `stop_reason` values in the Claude Messages API mean the output should be treated as truncated. The `stop_reason` field reports why generation ended.

`model_context_window_exceeded` says the response filled the model's context window.

`server_timeout`, a beta value, applies to requests with Resumable Messages enabled, the beta feature that lets one turn span several requests. It means the API ended the request at or before its server timeout. The generator should then check `stop_details.resumption`, and resume the turn if it has the type `available`.

Both values should trigger the badge. One exception affects handling: when a request enables Resumable Messages, `model_context_window_exceeded` is handled by the Resumable Messages steps in place of the standard ones.